With the advisor tool, which is in beta, Claude Sonnet 5.6 accepts Claude Mythos 5.2, 5.1 and 5; Claude Fable 5.2, 5.1 and 5; Claude Opus 5.6, 5.5 and 5; and Claude Sonnet 5.6 itself as advisors. Any model outside that list, Claude Sonnet 5.5 and Claude Opus 4.8 among them, makes the request return a 400 error. Your code can't read the advice, which is returned encrypted in an `advisor_redacted_result` block.